# `MAX_THINKING_TOKENS=0` and `--thinking disabled` in Claude Code

`MAX_THINKING_TOKENS=0`, `--thinking disabled` and the per-model thinking toggle are three Claude Code controls for turning thinking off. Version 2.1.166 (June 6, 2026) made all three disable thinking on models that think by default when accessed via the Claude API. Behavior on third-party providers was left unchanged by that release.

```
claude --thinking disabled
```